Fenced code blocks tagged `html`, `svg` or `json` receive special handling in the claude-api skill's full eval viewer, `build-report.mjs`. When one appears inside the `content` of an assistant turn in a trace, the viewer adds a "> Render" toggle to it automatically, with no work from the eval runner. The exception is a turn that already has `attachments`: there the toggle is suppressed and the attached file is the single source. The lite report, which inlines no transcripts, offers no such toggle.